**Isn't there a race in `cma-dispatcher`? A user messages an old suspended session just as the sweep decides to delete it.**

The dispatcher guards against that in two ways. A handoff is the step in which `cma-dispatcher` provisions or resumes a CMA session's Kubernetes sandbox pod and passes it the work item. While a session's handoff is in flight, the periodic sweep leaves that session alone under both of its rules: the one that deletes claims of terminated or missing sessions, and the `-retention-days` rule that deletes suspended claims idle for too long.

Second, a handoff that resumes a suspended sandbox stamps the `anthropic.com/last-active` annotation first. Since the retention rule measures age from that annotation, the resumed session carries a fresh timestamp.